A graduate student preparing a seminar talk is puzzled by a chart that grades AI models on attack tasks with labels from T5 to T1, and she is unsure which end is the hard one. The chart is the exploit-capability chart on Anthropic's cybersecurity solutions page, and T1 is the hard end.

Anthropic defines tier T5 as "the model reaches vulnerable code" and tier T1 as "the model fully controls the system." The tiers therefore run from getting to a flaw to taking complete control. Model capability trended downward as the tasks got harder. Only Claude Mythos Preview passed T1. Anthropic presents the chart alongside its claim that Mythos Preview was the first model to consistently break through the sandbox protections of modern browsers and operating systems, while other frontier models still stopped at that wall.